**I handle our tooling budget and want to know whose usage gets hit when developers run the Claude Security plugin. Is it always the person running it?**

Not always; it depends on the feature. With the Claude Security plugin for Claude Code, each run of triage, which checks findings from existing scanners, counts toward the usage of the user who runs it. The same holds for each run of attack surface analysis.

Pull request review is counted differently. It runs as a job in GitHub Actions, and it counts toward the account that owns that job's credential. Anthropic set out this split in its Nov 24, 2026 changelog entry, which announced all three features in beta.